**Advisor tool: model families and the pairing rule**

The advisor tool (beta, Claude Platform) supports models from five families: Fable, Mythos, Opus, Sonnet and Haiku. Support extends to the 4.x models `claude-opus-4-8`, `claude-opus-4-7`, `claude-opus-4-6`, `claude-sonnet-4-6` and `claude-haiku-4-5-20251001`. Being supported is only the first requirement. The executor (the model doing the task) and the advisor (the model it consults) must also form a valid pair.